International orders involve customs, and handling customs from Claude is one capability of the Shippo connector. Three related capabilities appear with it in the Claude marketplace listing: scheduling pickups, generating manifests, and running batch shipments. A user shipping abroad or at high volume can carry out this work in Claude against their own account with Shippo, the multi-carrier shipping software that connects to USPS, UPS, FedEx, DHL, and 40+ more carriers.